**From single-player to multiplayer work with AI**

On June 24, 2026, Anthropic published "Building effective human-agent teams," an article in its Perspectives category tied to the product Claude Tag. The article describes a change in how people work with AI. Working with AI once meant one person and a single chat window. AI then grew more capable at complex, long-running work such as coding, research and financial analysis, and it spread to the terminal, the IDE, spreadsheets and decks. Even so, Anthropic writes, the experience stayed "single-player": one human worked with one agent on individual tasks.

The "multiplayer" experience puts humans and agents on one team with shared goals. Anthropic credits tools like Claude Tag with this change, because they let humans and agents collaborate in the same workspace. The article compares the arrangement to a multiplayer game in which teams of humans set the strategy and Claude executes the work.

"Multiplayer agents" is the article's name for AI models that work with many different humans at the same time. They resemble regular agents in having their own memory and skills. They differ in two respects: they hold their own credentials, and they live in the places where work happens. At Anthropic, those places are team collaboration tools like Slack.

At the time of publication, Anthropic said it had been testing the technology required for successful human-agent teams for the last several months. It treats an agent's technical capabilities as the foundation for participating across a team of many humans, and it concludes that success requires more than that foundation. Teams also need specific ways of working and shared norms.